Sam is drawing a timeline that links each permission prompt to its answer and its tool call. He pairs them by tool name, and the result has mismatches and apparent duplicates.

Control blocks (`type: "control"`) in the Compliance API's remote session messages endpoint (`GET /v1/compliance/apps/sessions/remote/{claude_remote_session_id}/messages`) carry better keys:

- `request_id` is shared by a request and its answers.
- `tool_use_id` identifies the `tool_use` block concerned, such as `toolu_01AbC...`, though that block may not be returned.
- `tool_name` names the tool. On a `remote_tool_call`, a request sent to the user's computer, it is the name on that computer and can differ from the `tool_use` block's `name`.

All three are null when not known or withheld. For duplicates, `replay` is true on a copy of an earlier event, and null otherwise or when not known. A Control block's `truncated` is always false.